A recipe app generates meal plans with Claude Managed Agents (beta), starting sessions from its server with a workspace key. The developer opens the **Usage** page in the Claude Console, groups by key, and sees an entry that matches none of the keys he named.

Sessions started with a workspace key or by a deployment are reported under an Anthropic-managed service account, which has an ID like `svac_...`. Anthropic creates one for each workspace where sessions run. The **Usage** page (`platform.claude.com/spending/api-usage`) presents that account in two ways. With **Group by** set to **API key**, its usage carries the label **Managed Agents**. In the **Account** filter, it is listed by its ID.

To locate the meal-plan usage, he can read the **Managed Agents** entry, or look for the `svac_...` ID in the **Account** filter.